Lena maintains a Model Context Protocol (MCP) server written against the 2025-11-25 specification. In one handler, the server slips an unrelated question to the client onto the stream it opened to answer a different call. The commit message says this was allowed, and she wants to know if that was true.

The 2025-11-25 wording was a recommendation. When responding to a POST request in the Streamable HTTP transport, the server **MAY** send JSON-RPC requests and notifications before the JSON-RPC response, and those messages **SHOULD** relate to the originating client request. SEP-2260 (created 2026-02-16, Final) set out to tighten that language, changing **SHOULD** to **MUST** for POST-initiated streams. Lena rewrites the handler so that everything sent ahead of the response relates to the request that opened the stream, and she checks the current MCP specification for later changes.